**Registering an MCP server from JSON you already have**

Given a ready-made JSON description of an MCP server, you can hand it to Claude Code as a single argument together with a server name. Check two things first: the object follows the MCP server configuration schema, and your shell escaping keeps it intact. Afterwards, `claude mcp get weather-api` confirms that a server named `weather-api` was added. The subcommand that accepts the JSON is `claude mcp add-json`:

```bash
claude mcp add-json weather-api '{"type":"http","url":"https://api.weather.com/mcp","headers":{"Authorization":"Bearer token"}}'
```